Where should the files go? A developer at a drone-mapping startup is saving the results of each Claude agent run and plans to build each path from the name that comes with the file.

That name was picked by the agent or by whoever uploaded the file, so the program has no control over it. Files downloaded from a Claude Managed Agents session (beta; a session is one agent run) should be stored under their file ID, in a directory per session. With the Anthropic Go SDK, where `f` is a listed file and `data` is its downloaded content:

```go
outDir := filepath.Join("session_files", session.ID)
if err := os.MkdirAll(outDir, 0o755); err != nil {
    panic(err)
}
if err := os.WriteFile(filepath.Join(outDir, f.ID), data, 0o644); err != nil {
    panic(err)
}
fmt.Printf("%s %q\n", f.ID, f.Filename)
```

`Filename` is still printed beside the ID for reference, but it stays out of the path.